**How `anthropic.Anthropic()` chooses between two credentials**

`anthropic.Anthropic()`, the Python SDK client for Claude Platform, sends the API key whenever it finds both `ANTHROPIC_API_KEY` and `ANTHROPIC_AUTH_TOKEN` in the environment. The access token goes unused in that case, and the `ant` CLI makes the same choice. This matters for Admin API calls that set up a customer-managed encryption key (CMEK), because those calls need an access token with the `org:admin` scope. Put the token in `ANTHROPIC_AUTH_TOKEN` and remove the other variable first.

```bash
export ANTHROPIC_AUTH_TOKEN="<your-access-token>"
unset ANTHROPIC_API_KEY
```